**Full list of advisor error codes for alerting**

*Building a dashboard. I hit `max_uses_exceeded` once, buried in the response. What other codes can show up there?*

There are seven. When a consultation fails in the Claude API advisor tool (beta), the `advisor_tool_result` block's `content` has type `advisor_tool_result_error` and carries an `error_code` field:

```json
{"type": "advisor_tool_result_error", "error_code": "max_uses_exceeded"}
```

The possible values are `max_uses_exceeded`, `prompt_too_long`, `too_many_requests`, `overloaded`, `unavailable`, `execution_time_exceeded` and `model_not_found`. The one you saw means the request went over the optional `max_uses` cap, which limits advisor consultations per request. To count these, inspect the content type of each `advisor_tool_result` block, because the block type is identical for success and failure. An invalid pairing of request model and advisor model is separate: it returns `400 invalid_request_error`.